# Design note: attributing tool calls to subagents in the Multi-Agent Research System

**Context.** In the Multi-Agent Research System (the Python `research-agent` demo in `anthropics/claude-agent-sdk-demos`), the Lead Agent coordinates the research and delegates to subagents. Its tool for doing so is `Task`. Searching, charting and report writing are assigned to the subagents, so a record of the session has to say which agent made each call.

**Interception.** The demo tracks all tool calls with SDK hooks, which are functions that intercept a tool call. It places them both before and after execution, illustrated by this pattern:

```python
hooks = Hooks(
    pre_tool_use=[tracker.pre_tool_use_hook],
    post_tool_use=[tracker.post_tool_use_hook]
)
```

**Recorded details.** Four things are tracked for each call:

- Who: the agent, under a label such as RESEARCHER-1 or DATA-ANALYST-1
- What: the tool name, such as WebSearch, Write or Bash
- When: a timestamp
- Input and output: the parameters and the results

**Attribution.** The "who" comes from `parent_tool_use_id`, the value that links a tool call to its subagent. Suppose the Lead Agent spawns a Researcher through the `Task` tool and that spawn gets the ID "task_123". From then on, every tool call from that Researcher includes `parent_tool_use_id = "task_123"`. The hooks read this ID to identify the subagent behind the call.